**Lab exercise: make a `POST` request succeed in a Claude Tag Slack thread**

*Requirements:* a Claude Enterprise organization, the Claude Tag API (beta, header `experimental-claude-tag-2026-10-21`), the Python SDK, and an Enterprise Admin API key with `write:claude_tag`.

**Starting state.** A Claude Tag Bundle holds an allow entry, a domain entry that lets Claude's network requests reach `status.example.com`. It was created with the defaults: `GET`, `HEAD` and `OPTIONS` on port 443. Because the entry names the host but permits only those methods, Agent Proxy (Claude Tag's network layer) refuses a `POST` to it.

**Step 1. Send the update.**

```python
import anthropic

client = anthropic.Anthropic()

domain = client.beta.organization.claude_tag.bundles.domains.update(
    "apr_01Tk7mWb4XcQ9dF2yLs8Vn3e",
    bundle_id="capp_011CZkZjLP1cWxj5EtMmdgbq",
    match={"methods": ["GET", "HEAD", "OPTIONS", "POST"]},
)

print(domain.match.methods)
```

**Step 2. Look at what the request omits.** It carries no `hosts` and no `ports`. Omitted fields hold on to their stored values, so the entry still covers `status.example.com` on port 443. Its ID is still `apr_01Tk7mWb4XcQ9dF2yLs8Vn3e`.

**Step 3. Look at what the request repeats.** All three original methods appear beside `POST`. A list in an update overwrites the stored list and isn't merged with it. Sending `["POST"]` alone would have removed `GET`, `HEAD` and `OPTIONS` from the entry.

**Step 4. Wait, then retry.** Domain changes reach Slack threads within about a minute. There is no need to open a fresh thread, because threads that are already running receive the change along with new ones.

**Check your understanding.** A colleague has Claude polling the same host with `GET` in a thread opened an hour ago, in a channel where this Bundle is attached. Would the mistaken `["POST"]` update have touched that work? Yes: within roughly a minute, the entry would no longer have allowed those `GET` requests.